Diego, a backend developer at a logistics firm, has worked out with Claude the queries he wants on a Better Stack dashboard. Now he is unsure which kind of chart suits each query, which units to show, and which settings are available.

This is the moment for chart-generation, a skill in the Better Stack plugin for Claude. The plugin's marketplace listing describes it as a complete reference for chart types, units and settings on Better Stack dashboards. Its timing is stated too: it should be loaded right before creating charts, after the queries have been built with the query skills. The order is queries first, then chart-generation, then the charts themselves. Since Diego's queries are finished, he has reached the step where the reference applies.